An account executive is about to email a customer contact about a new add-on when he notices that the same person asked the help desk for assistance yesterday. He is unsure whether this is routine noise or something that should shape his message. The Contact Signals Interpretation Guide, part of the contact-research skill in the partner-built Common Room plugin in Anthropic's knowledge-work-plugins repository, lists "Support ticket opened" among its activity signals.

Its interpretation reads: "Experiencing friction — empathy opportunity." The guide takes the ticket to mean that the contact is running into difficulty, and it frames that moment as a chance for the seller to show empathy. Applied to the account executive's case, the ticket tells him that his contact is having trouble, and his email can begin by acknowledging it.